To express savings as a percentage, subtract the new measurement from the baseline, divide by the baseline and multiply by 100. Applied to tokens and to seconds, the two Python expressions are:

```python
(total_tokens - total_tokens_ptc) / total_tokens * 100
(elapsed_time - elapsed_time_ptc) / elapsed_time * 100
```

Here `total_tokens` and `elapsed_time` come from traditional tool calling, while the `_ptc` variables come from a run where Claude's code called the tools in the code execution environment. A Claude Cookbook tutorial of November 24, 2025 put these reductions in a pandas DataFrame, next to API calls, total tokens and elapsed time, to evaluate Programmatic Tool Calling (PTC) on the Claude API.